**Q: Five-hour reset in Claude: what does it do, and how fast?**

It brings your five-hour session limit back to full, and it does so right away. A five-hour reset is one of the three types of limit reset that Anthropic occasionally gives to eligible Claude plans; the other two are the weekly reset and the Fable limit reset. If you've used up your five-hour session limit in the middle of some work, using the five-hour reset makes the full session allowance available immediately. Your weekly limits still reset on their usual day and time, and the reset can't be reversed after you use it.